**Missing quota for the default model on Agent Platform**

Quota for the default model matters when Claude Code runs on Google Cloud's Agent Platform, formerly Vertex AI, without a pinned model. If the project has no quota for that default model, Claude Code's requests can fail. The failures can continue until one of two things is done: the quota is raised, or a model version is pinned by setting an `ANTHROPIC_DEFAULT_*_MODEL` environment variable to a specific Agent Platform model ID.